Some failures in a Claude app announce nothing: the cached prefix is invalidated, and the cost numbers collected afterward no longer reflect a properly working setup. Silent invalidation of this kind is the most common way prompt caching goes wrong. Since every cost comparison in an eval-driven search rests on a working cache, prompt caching is classed as configuration whose health gates the measurements, rather than as an option to tune alongside model and effort.